The release ledger is the list of releases built in step 3 of the SDK Upgrade Workflow, a reference in the partner-built Zoom plugin for Claude. It collects all Zoom SDK releases from `current_version` (exclusive) up to `target_version` (inclusive), with upgrade steps sorted in ascending version order. Each entry captures five things: version, release date, release URL, breaking/deprecated notes and required migration actions.